A finance engineer at a logistics company wants a script that labels each team's Claude projects by cost center. She has an Admin API key, and she needs to know which address to call and whether the feature has to be switched on in her requests.

What she is looking for is project tags, managed through the Claude Admin API. A project tag pairs a tag key, such as a cost center, with a value on a project. The feature is in beta, and its beta header is:

```
ce-project-tags-2026-10-09
```

Every project tag endpoint shares one base path:

```
https://api.anthropic.com/v1/organizations/apps
```

Her script can hold that base as a constant and append each endpoint's path. Listing the organization's tag keys, for example, is a `GET` request to `https://api.anthropic.com/v1/organizations/apps/project_tag_keys`.